**What was etoro actually trying to get done in 2026?**

The trading and investing platform etoro had four goals for 2026, as Anthropic's case study lays them out. It set out to rebuild its mobile app, launch a pro desktop platform for active traders, open an App Store to outside developers, and carry a new brand across the world. Each piece had to work across trading, investing, wealth management, and neo-banking, and each had to hold up to regulators in multiple markets. Founder and CEO Yoni Assia described the aim this way: "The ambition is not to build a trading app with AI added to it. It is to build an intelligent financial ecosystem where people can access the tools and capabilities they need in one place."